# How to prepare a Claude Code cloud session before you walk away

A cloud session runs Claude Code in a cloud VM rather than on your computer. It needs no local setup, so it suits running several tasks in parallel or working on a repository you have never cloned. You need a Pro, Max, Ultra, or Team plan, or an Enterprise premium seat or Chat + Claude Code seat.

1. **Write down what Claude will need.** On a long task, Claude works for hours with whatever it can reach, and you aren't there to supply a missing file or tool.

2. **Locate each item.** These stay behind with a fresh clone:
   - uncommitted changes and unpushed commits
   - MCP servers added at local or user scope, which are saved in `~/.claude.json` on your machine
   - interactive sign-ins such as AWS SSO, whose browser-based login can't run in a cloud session
   - services the VM isn't allowed to call, since network access is limited by default

3. **Push local work.** When you launch from the terminal, the VM clones the current directory's GitHub remote at the current branch and doesn't copy your checkout. If the Claude GitHub App is installed on the repository, unpushed commits never reach the VM. If the app isn't installed, or there is no git remote, Claude Code uploads your local repository instead.

4. **Commit your own configuration to the repository** so that it is part of the clone.

5. **Start the session** with a description of the task:

```bash
git status
git push
claude --cloud "Update the README to match the current setup steps"
```

Steps 1 and 2 aren't specific to cloud sessions. Apply them to any long Claude Code task, and to any other work you give Claude without watching it.